**Reading a step's token counts in TypeScript**

Input and output token counts for one request/response cycle sit one level below the assistant message in the TypeScript version of the Claude Agent SDK, and so does the ID that tells steps apart. Code has to reach through an inner object to get them:

```typescript
// message is an assistant message
const { input_tokens, output_tokens } = message.message.usage;
const stepId = message.message.id;
```

That inner object is a `BetaMessage`, reached as `message.message`. Since parallel tool use repeats an ID across several messages, each ID should be counted once.